**Skills enabled in Claude settings**

Skills that you have enabled in your Claude settings are available in all Claude for M365 add-ins: Claude for Excel, Claude for PowerPoint, Claude for Word, and Claude for Outlook. A Skill is a reusable task recipe. This availability holds when you sign in directly with your Claude account. It does not hold when you connect through a third-party platform such as Amazon Bedrock, Google Cloud Vertex AI, Microsoft Foundry, or an LLM gateway.